# Questions and answers about `/comps`

**What is `/comps`, and where is it defined?**
It is a slash command in the financial-analysis vertical plugin of Anthropic's GitHub repository anthropics/financial-services. The file `plugins/vertical-plugins/financial-analysis/commands/comps.md` defines it. Given a company name or ticker as its argument, it directs Claude to build an institutional-grade comparable company analysis covering operating metrics, valuation multiples and statistical benchmarking.

**What is inside the Excel file?**
A header block states the analysis title, companies, date and units. The workbook also has an Operating Statistics & Financial Metrics section and a Valuation Multiples section, with a statistical summary for each metric, plus a notes section that records sources and methodology.

**What units and periods does the output template show?**
Figures are in USD millions, and the header names the sector, the companies and an as-of date. Revenue and EBITDA (earnings before interest, taxes, depreciation and amortization) appear on an LTM basis, meaning last twelve months. Growth appears year over year (YoY).

**Can some peers use fiscal-year numbers while others use LTM?**
No. The quality checklist applied before delivery requires consistent time periods, either all LTM or all FY (fiscal year).

**Does the metric list change with the industry?**
Yes, the command adds industry-specific metrics. Manufacturing companies get Asset Turnover and CapEx/Revenue (capital expenditure relative to revenue). Healthcare companies get R&D/Revenue (research and development relative to revenue) and Pipeline Value. Software/SaaS, Retail and Financials have their own additions.

**Is the result checked for plausibility?**
The checklist requires that sanity checks pass before delivery, meaning that margins are logical and multiples are reasonable.